After a request passes through Claude Platform's beta client-side fallback middleware, more than one model may have been involved, because a refusal can trigger a retry on a listed fallback model. The response itself tells the developer which ones ran. Two places hold that information: the `model` field and the `fallback` blocks.